For the `ant` CLI, the Claude API's command-line tool, `go install` is the from-source option, and it needs Go 1.26.11 or later.

```bash
go install github.com/anthropics/anthropic-cli/v2/cmd/ant@latest
```

The resulting binary lands in `$(go env GOPATH)/bin`. When that directory is not yet part of `PATH`, this line adds it:

```bash
export PATH="$PATH:$(go env GOPATH)/bin"
```